A toy manufacturer runs its European, Asian and American branches as three Claude organizations linked under one parent organization. An engineer is designing a service that labels claude.ai projects by product line, and her secrets checklist has one line for one credential.

Project tags are the feature for these labels. The project tag endpoints are in beta, so requests use the beta header `ce-project-tags-2026-10-09`, and they use an Admin API key. Each Claude organization linked under a parent organization needs its own Admin API key, so her checklist needs three lines, one per branch.

In practice the service records which organization each project belongs to and picks that organization's key before sending the request.